The policy-monitor skill in Anthropic's claude-for-legal repository loads its current state from `~/.claude/plugins/config/claude-for-legal/ai-governance-legal/CLAUDE.md`. It reads three sections of that file. `## AI policy commitments` holds commitments extracted from the published policy. `## Use case registry` lists approved, conditional and never use cases. `## Outputs` gives the outputs folder path, the location of the AI policy document and the last sweep date. The skill uses this state to compare the company's AI policy with its practice.